`anthropic.lib.environments` is the Python module that holds `EnvironmentWorker`, the self-hosted worker class for Managed Agents (beta). TypeScript imports it from `@anthropic-ai/sdk/helpers/beta/environments` and Go from `anthropic-sdk-go/v2/lib/environments`. Calling `client.beta.environments.work.worker(...)` returns the same class, because that method is a factory for it. The `environments.work` group also has the client methods `poller`, `stats` and `stop`.

```python
from anthropic.lib.environments import EnvironmentWorker
```